A bike-courier dispatch agent calls routing tools and produces long replies. Its developer has heard that lengthening context storage midway forces a full rewrite and asks how closely the evidence matches this agent.

Anthropic's test of changing the prompt cache duration (5 minutes or 1 hour) mid-conversation ran on October 21, 2026, on the Messages API. It covered Claude Fable 5.1, Claude Opus 5.5, Claude Sonnet 5.5 and Claude Haiku 5.5, with adaptive thinking and `high` effort. Each setup had a cache breakpoint, a marker for where cached content ends, on the system prompt, plus either automatic caching or an explicit breakpoint on the last block. Conversations held about 5,000 or 100,000 tokens of filler text, with no tools and fixed one-word assistant turns containing no thinking blocks. The dispatch agent differs on tools and replies, so check the `usage` fields of its own responses after a switch.